**Comparison: Claude Code in the terminal, VS Code and the apps after 2.1.301 and 2.1.302**

Anthropic's agentic coding tool Claude Code runs on several surfaces. Version 2.1.302 brought some of them in line with the terminal, while certain 2.1.301 features are tied to particular surfaces.

| Behavior | Terminal | Other surfaces |
|---|---|---|
| Fork subagents (`subagent_type: "fork"`) | Already on by default | On by default from 2.1.302 in the desktop app, VS Code, `claude -p` and the Agent SDK; never offered by `claude mcp serve` |
| Main conversation's subagents | Run in the background | Always in the background from 2.1.302 in the desktop app and VS Code, rather than Claude choosing |
| A mod's tree above the question dialog | 12 plain rows | Markdown and up to 48 rows from 2.1.301 in VS Code and the desktop and mobile apps |

Fork subagents are switched off with `CLAUDE_CODE_FORK_SUBAGENT=0`. Nested calls follow a different rule from the table's second row: 2.1.302 made a subagent's own Agent calls run in the foreground by default in `claude -p`, the Agent SDK, the desktop app and VS Code.

A mod can draw interface elements, and 2.1.301 added `rows` to its `Input` for a text field of several lines in the terminal. There, Enter submits, and Shift+Enter or a backslash before Enter begins a new line.

VS Code received LaTeX rendering for Claude's responses in 2.1.301, covering `$$` and multi-line `\[ … \]` blocks along with inline `$…$` and `\(…\)`. That release also gave vim mode the bracket-matching `%` motion, usable alone or with d/c/y, and extended the `claude-api` skill with OpenTelemetry tracing guidance, including trace destination setup with the `ant` CLI.